Sparing users hours of manual spreadsheet review is the stated aim of one skill in the TRES Finance plugin for Claude Code. Given an XLSX report exported from TRES Finance, it is designed to bring failed checks, anomalies, large movements and headline metrics to the surface and to return them, along with action items, as a findings summary generated automatically. That skill is named tres-report-analyzer, and it lives in the anthropics/claude-plugins-community repository on GitHub.